**Q: A request from the `ant` CLI keeps failing. How do I see what actually went over the wire, and can I format the error?**

Add `--debug`. The Claude API's `ant` CLI then writes the complete HTTP request and response to stderr.

Error responses have their own output controls. `--format-error` picks the output format for an error the way `--format` does for a normal response. `--transform-error` filters or reshapes an error with a GJSON path (a query expression over JSON), just as `--transform` does for normal output.

```bash
ant models retrieve --model-id claude-opus-5-6 --debug --format-error yaml
```

If you need the command sent to a different API address while you investigate, `--base-url` overrides the API base URL. All four are global flags.